Vaults in Claude Managed Agents began supporting environment variable credentials on June 9, 2026. A credential of this type securely injects a secret into the agent's sandbox. It serves the programs an agent may run there that authenticate through environment variables: CLIs, SDKs, and other services that look for their secret in that way.